Noor supports a data engineering team whose Claude Code sessions behave differently on every machine. She traces the differences to automation that people attached to the tool themselves, some of which calls web addresses nobody on the team maintains anymore.

What she found are hooks, including HTTP hooks that target a URL. Claude Code managed settings offer hook restrictions through two keys. `allowManagedHooksOnly` restricts which hooks run. `allowedHttpHookUrls` restricts the URLs that HTTP hooks may use. The first concerns the hooks themselves and the second their web destinations, so Noor can address both of her findings.

She delivers the keys as managed settings, which take precedence over local developer configuration, through the Claude admin console, an MDM system, or a file on disk. Before rollout she reviews the full list of what still runs under `allowManagedHooksOnly`.